How can a developer check that the assertions in an answer from the Claude API have something behind them? One way is to confirm each assertion by means of a reference to its supporting material. That practice is called verifying claims with citations, and Claude Platform counts it among the ways to minimize hallucinations (fabricated or unsupported output). The companion practices are letting Claude be uncertain and anchoring its responses in direct quotes.